Whether last year's test prompts still resemble what users send to a Claude app today is for the app's owner to confirm; it should not be guessed from reading the prompts. Much else can be inspected, namely the cases themselves, the runner that executes the app on them and the grader that scores the outputs. That inspection comes ahead of any choice about reuse. `/claude-api build-eval` pairs the direct question about representativeness with an audit of the existing eval.